**Q: I'm trying to rebuild the history of which folder each Claude artifact lived in. Can I count on an event every time one leaves a folder?**

Not in every case. The Claude Compliance API activity `claude_artifact_moved` records an artifact being moved into a folder, out of one, or from one folder to another. It covers moves by the owner and moves by anyone else, and it doesn't matter whether a folder is shared. The gap is artifacts that leave their folder as part of some other event, such as the artifact's own deletion or the erasure of an account. Those might not appear as a move, so a history built from this type alone can be incomplete.

```
GET /v1/compliance/activities?activity_types[]=claude_artifact_moved
```